**Prompt caching and long waits in async tools**

The prompt cache has a lifetime, and that matters for async tools on the Claude Messages API. When Claude calls `wait`, the application may hold the call, leaving it unanswered until a running tool call has a result, the user writes, or the time limit passes. A wait that lasts longer than the cache's lifetime loses the cache.